**Meridian demo results, August 2026**

The Meridian demo from Claude Academy, recorded in August 2026, ran one field-extraction prompt over 50 project reports on three models. Claude Sonnet 5 and Claude Opus 5 each got all 50 cases right. Claude Haiku 4.5 got 42 of 50, which is 84%, and so did not clear the 90% accuracy floor, the share of cases a model had to get right to ship. Meridian is fictional, these outcomes hold for that task and prompt only, and newer models will give different results.